**Back on Claude Opus 4.6 we made the model post a status message at regular points so users could see it was working. Should I carry that over to Claude Opus 5.6?**

No, swap it out. Messages API code that migrates to Claude Opus 5.6 from Claude Opus 4.6, Claude Opus 4.5 or Claude Opus 4.1 should replace forced status messages with progress updates. Watch where you make the edit. If it changes the `system` or `tools` parameter, apply it in new conversations. To apply it in a conversation that is already running, you might need to drop the blocks that then fail. The step isn't listed for any other starting model.